Lever ranking and lever sequencing are two separate decisions in a Claude API cost-optimization pass, where a lever is one change meant to cut spend. Ranking by expected savings decides which levers make the shortlist and where the eval budget goes. Sequencing is fixed: free wins first (changes such as prompt caching or batch processing that lower cost without lowering output quality), then effort and budgets, then the model. The top-ranked lever can therefore be the last one applied.